**Registering an encryption key needs more than the User role**

A developer with `roles/claude.user` can send messages on Claude Models on Google Cloud (Anthropic managed) yet gets HTTP 403 when registering an encryption key with `POST /v1/organizations/external_keys`. Even looking up an existing registration at `/v1/organizations/external_keys/{external_key_id}` fails. Key registrations belong to the organization, and neither User nor Viewer includes any permission for them. Among predefined roles, `roles/claude.admin` alone supplies the five needed: `externalKeys.create`, `externalKeys.get`, `externalKeys.list`, `externalKeys.update` and `externalKeys.delete`.